The Claude Tag gateway sample keeps secrets out of its config file. The config names environment variables, and downstream credentials come from those variables rather than from values written in the file. Every claim comparison happens on signature-verified data through the JWT library, so the code contains no manual secret comparison. Its README advises that if you add a shared-secret check of your own, for example an extra header, you compare it with `hmac.compare_digest`, not `==`.